**Q: I tidied everything into `.claude-plugin/`, skills and all, and I also tried saving my MCP config at `~/.claude/.mcp.json`. Claude Code isn't picking up any of it. What did I get wrong?**

Both locations are wrong. The `.claude-plugin/` folder of a Claude Code plugin is for `plugin.json`, the manifest, and nothing else. Components saved inside it don't load. Move them up one level so that they sit directly under the plugin root, beside that folder: `my-first-plugin/skills/`, `my-first-plugin/agents/`, `my-first-plugin/hooks/hooks.json`, and `my-first-plugin/.mcp.json`.

The second problem is the root itself. The plugin root is the plugin's own directory, the one you pass to `--plugin-dir`, and `~/.claude/` itself isn't a plugin root. A `.mcp.json` saved at `~/.claude/.mcp.json` therefore doesn't load. Put the MCP server definitions in the plugin's directory.